Editing a long podcast season with an assistant on Claude Opus 5.5 means hundreds of turns, so the app keeps only the recent ones. Its developer wants those recent turns to keep their reasoning too.

On the Claude API, preserved thinking verifies a replayed `thinking` block only when the conversation before it is unchanged (the prefix check). After a client-side sliding window or keep-tail compaction, the retained turns' thinking cannot verify unless the app uses the `compact-2026-09-04` beta. That beta enables on-demand compaction, and thinking in retained turns verifies when those turns sit behind an on-demand compaction block.

One design change comes with it. A window that merely discards old turns does not qualify: under the beta it must summarize them rather than only drop them. The podcast app therefore enables `compact-2026-09-04` and has the older episode discussions summarized through on-demand compaction.